`Betas = ["server-side-fallback-2026-07-01"]` is required on the beta messages call (`client.Beta.Messages`) in the Anthropic C# SDK for either form of server-side refusal fallback, which lets another model re-serve a declined request. It pairs with one of two `Fallbacks` values:

```csharp
// the API's "default" form
Betas = ["server-side-fallback-2026-07-01"],
Fallbacks = new Default(),
```

```csharp
// the array form, naming the fallback model
Betas = ["server-side-fallback-2026-07-01"],
Fallbacks = new([new("claude-opus-4-8")]),
```

The only platforms for which these forms are documented are the Claude API and Claude Models on Google Cloud (Anthropic managed). `claude-sonnet-5-5` and `claude-sonnet-5-6` requests cannot name `claude-opus-4-8`.